A construction firm marks unfinished bid documents and the email about them with a Microsoft Purview label. Sofia, the administrator, wants Claude to leave those drafts alone when estimators work with Microsoft 365.

The setting for this is `sensitivityLabels`, which Claude Desktop v5.11492.0 (2026-11-12) added to the configuration reference for third-party (3P) deployments, those that use the organization's own model provider. It goes on the built-in Microsoft 365 entry of `managedMcpServers`. There it blocks OneDrive and SharePoint files and Outlook email that carry the Microsoft Purview labels listed in it, so Sofia lists the label that the firm puts on its drafts.

She updates the devices first. Versions before 5.1231.0 block only files, or nothing, so an old laptop wouldn't block the labeled Outlook email.